# Exercise: trace a new issuer through a split metadata setup

**Background.** In Claude Enterprise, split metadata sends Claude to a private OAuth authorization server through an MCP tunnel by editing two metadata documents. The `issuer` changes to the tunnel hostname of the authorization server's route.

**Given.** The routes are `docs` for the MCP server and `auth` for the authorization server. The new `issuer` is `https://auth.abc123.tunnel.anthropic.com/realms/example`. A connector already exists without the **Tunnel OAuth configuration** setting.

**1. Which authorization server file gets edited?**
Because the issuer has a path, it is `/.well-known/oauth-authorization-server/realms/example`. A pathless issuer would use `/.well-known/oauth-authorization-server`, or `/.well-known/openid-configuration` where that is the only one published.

**2. What goes in `/.well-known/oauth-protected-resource`?**
The full issuer, path included:

```json
{
  "resource": "https://docs.abc123.tunnel.anthropic.com/mcp",
  "authorization_servers": ["https://auth.abc123.tunnel.anthropic.com/realms/example"]
}
```

Without a path, the entry would be `https://auth.abc123.tunnel.anthropic.com`.

**3. The redirect after sign-in carries an `iss` value with the old issuer. What happens?**
Claude refuses the sign-in. Any RFC 9207 `iss` value has to be an exact match for the new `issuer`. Servers that add their own issuer to the redirect, as Keycloak does, should use **Tunnel OAuth configuration**.

**4. The tokens contain the issuer. What does the MCP server need?**
It has to accept both values, old and new, and this preparation comes before the documents are edited.

**5. When does Claude see the edits?**
Wait 5 minutes, and Claude reads the metadata again at the next sign-in. Had there been no connector, an Owner would add one with **Tunnel OAuth configuration** off.